`{type: agent_toolset_20260401}` with nothing else attached gives a Claude Managed Agents agent all eight prebuilt tools: `bash`, `read`, `write`, `edit`, `glob`, `grep`, `web_fetch` and `web_search`. Because the last two reach the web, the recommended starting config names both of them and disables them, so that the result does not depend on the API default:

```
configs: [{name: web_fetch, enabled: false}, {name: web_search, enabled: false}]
```